To learn which part of a thinking-off request the Claude API disliked, read the text before the colon in the 400 response. A path made of `thinking`, then a type, then a field name identifies both the mode in use and the surplus setting. If the request paired `"disabled"` or `"between_tools"` with `block_binding`, `budget_tokens` or `display`, the repair is to cut the object back to its type:

```json
{
  "thinking": {"type": "disabled"}
}
```

The `invalid_request_error` that behaves this way has the form `thinking.{type}.{field}: Extra inputs are not permitted`.